**Q: My understanding is that `/apollo:sequence-load` enrolls contacts straight away without showing me who they are. Correct?**

That's not how it works. The `/apollo:sequence-load` skill in the Apollo plugin for Claude Code and Cowork previews the candidates before enrollment, and it shows a full summary afterward.

The skill finds contacts that match your targeting criteria, enriches them, and creates them as contacts with deduplication. It then bulk-adds them to an Apollo outreach sequence. That sequence is an existing one in Apollo. Keep in mind that the bulk enrichment step uses 1 Apollo credit per person in the batch.